# How to Fix Three DestVI Problems at the Stage Where They Appear

DestVI is the scvi-tools method that estimates cell type proportions for each spot (measured location) in spatial transcriptomics data, using an annotated single-cell dataset as its reference. The causes and fixes below come from the spatial deconvolution guide of the scvi-tools skill in Anthropic's bio-research plugin (GitHub repository anthropics/knowledge-work-plugins).

**1. Count the shared genes.** DestVI requires gene overlap between the single-cell reference (`adata_sc`) and the spatial data (`adata_spatial`).

```python
common_genes = adata_sc.var_names.intersection(adata_spatial.var_names)
print(f"Common genes: {len(common_genes)}")
```

A low count, according to the guide, comes from the two datasets naming their genes differently. Convert the names between Ensembl IDs and gene symbols so that both datasets use one scheme, then repeat the intersection.

**2. Watch the training time.** The guide's `deconvolve_spatial` pipeline trains two models: a CondSCVI model on the reference, then the DestVI model on the spatial data.

```python
ref_model.train(max_epochs=max_epochs_ref)
spatial_model.train(max_epochs=max_epochs_spatial)
```

The defaults are `max_epochs_ref=200` and `max_epochs_spatial=500`. If training is slow, the stated cause is a large spatial dataset, and the guide recommends two changes: reduce `max_epochs` and increase `batch_size`.

**3. Inspect the proportions.** After training, the pipeline retrieves the estimates.

```python
proportions = spatial_model.get_proportions()
```

NaN values in this output point to missing cell types, the guide says. Return to the single-cell reference and make sure that every cell type you expect is included in it.